`.type` and `.text`, the two accessors used to read a reply in the Anthropic Ruby SDK, each hide a trap. `.type` returns a Symbol, so the check is written against `:text`, and a comparison with the String `"text"` is wrong. `.text` works on TextBlock entries only; on another entry of `message.content`, such as a ThinkingBlock or a ToolUseBlock, it raises `NoMethodError`. One guard avoids both problems, where `message` is a Claude API response from `client.messages.create`:

```ruby
message.content.each do |block|
  puts block.text if block.type == :text
end
```